**Q: Once a subagent in Claude Managed Agents reports back, is it gone? I thought delegation was fire-and-forget.**

It isn't. A subagent is an agent that the session's agent delegates a task to under multiagent orchestration (beta), and each one works in a session thread of its own. That thread remains available until you archive it, so the delegating agent can send follow-up messages after reading the report.

The delegating agent is the one that determines what happens next, which may include going back to the same subagent with another question. You have visibility too: subagent threads can be listed and streamed, so you can watch what each subagent is doing.